**Message types in the Claude Agent SDK: `system`, `assistant`, `result`**

`system`, `assistant` and `result` are the three message types that the Claude Agent SDK's TypeScript Hello World example describes for the messages returned by `query()`. A `system` message carries system-level messages and prompts. An `assistant` message is one of Claude's responses and contains the actual message content. A `result` message holds tool execution results. Code tells them apart by reading `message.type`, as in `message.type === 'assistant'`.